**Adding a route when the certificate lists names one by one**

A self-issued proxy certificate that names only `wiki.<tunnel-domain>` has no DNS name matching a new `tickets` route. In MCP tunnels on Claude Platform (research preview), the server certificate shown during inner TLS needs a name matching `<route>.<tunnel-domain>`. The certificate can be issued with `tickets.<tunnel-domain>` included, or with the wildcard `*.<tunnel-domain>`, which covers every route. Either entry belongs in the certificate's Subject Alternative Name.